**Which commit did the marketplace last read?**

Sofia reviews Plugin changes for an engineering firm. After a merge, she wants to confirm which commit the firm's Git-synchronized plugin marketplace last saw.

She reads `last_sync_read_sha` on the items of `anthropic_beta_plugin_marketplaces`, a data source in the public-beta Anthropic Terraform provider. It is the commit read by the last synchronization attempt that reached the repository, whether or not the content was then accepted. A matching commit therefore does not prove acceptance, so she checks `sync_status`, the most recent synchronization's outcome, alongside it.

```hcl
data "anthropic_beta_plugin_marketplaces" "gh" {
  source = "github"
}

output "commits" {
  value = [for m in data.anthropic_beta_plugin_marketplaces.gh.items :
    { sha = m.last_sync_read_sha, status = m.sync_status }]
}
```

An attempt ending `failed_auth` or `failed_transient` leaves the value unchanged. It is null until an attempt has first read the repository, and for a marketplace not synchronized from a repository.